**Confirming normal access under a Claude for Government tenant restriction**

A tenant restriction limits Claude for Government traffic from your network to the tenants listed in the `Anthropic-Allowed-Tenant-Ids` header that your proxy injects. To verify that it still admits your own users, set the proxy's allowlist to your real tenant ID and repeat your test request through the proxy. The request should succeed. Anthropic provides the tenant ID during onboarding, and Anthropic support can supply it if you do not have it on hand.